An airport lost-and-found desk uses a Ruby tool that matches item descriptions with Claude on Microsoft Foundry. The developer holds a resource name and a key, and searches in vain for a separate Microsoft-specific gem.

The client is already there: `Anthropic::FoundryClient` is part of the main `anthropic` gem, the Anthropic Ruby SDK. It takes `resource:` and `api_key:` in its constructor:

```ruby
client = Anthropic::FoundryClient.new(
  resource: "your-resource",
  api_key: "your-api-key"
)
```

The same two values can come from the environment instead, through `ANTHROPIC_FOUNDRY_RESOURCE` and `ANTHROPIC_FOUNDRY_API_KEY`.

Should the desk later authenticate with Microsoft Entra ID, the developer keeps `resource:` and passes `azure_ad_token_provider:` to the constructor in place of `api_key:`.